A trust and safety analyst at a news site is browsing Anthropic's claude-cookbooks GitHub repository and comes across a list of rules about user comments, spam and product reviews. She wonders whether these are rules that Anthropic applies, and whether she can cite them in a report as an industry example.

She should not cite them that way. The file is `capabilities/content_moderation/data/ugc/policies.md`, and it is example data for the repository's content moderation recipe. It is neither a real company's policy nor an Anthropic policy. Its title is "Community Content Policy — Northwind Media", and Northwind Media is a sample company. The file covers user-generated content and is written in plain English. It suits the recipe's stated purpose, which is to "Turn a written content policy into rules a program can enforce." The analyst can read it as an illustration of the kind of document that the recipe starts from.